# Decision Guide: Choosing a Skill in Lead Follow-Up for GoHighLevel

MakeBox's Lead Follow-Up for GoHighLevel plugin, listed in the Claude marketplace, includes six skills: `check-follow-up-results`, `find-waiting-leads`, `more-gohighlevel-tools`, `revive-quiet-leads`, `set-follow-up-reminders` and `write-follow-ups`. Each is a named task handler whose description says when it applies. Two have plain roles: `find-waiting-leads` finds leads who need an answer, and `write-follow-ups` drafts and sends approved messages. The questions below sort requests among the other four.

**Has the lead stopped answering?** Requests about cold, dead, old or ghosted leads point to `revive-quiet-leads`. It finds those GoHighLevel leads and writes one short message for each to bring them back. Nothing is sent until it is approved.

**Is the aim to plan a later contact?** When someone wants the next follow-up with one or more leads planned, or wants no lead forgotten, `set-follow-up-reminders` applies. The reminders become tasks on GoHighLevel contacts, each with a clear title, a date and a time.

**Is the question about messages already sent?** Asking whether leads replied, whether an SMS was delivered, or how the follow-ups went calls for `check-follow-up-results`. It reports the follow-up messages that were delivered, those that failed, and the people who wrote back.

**Does no installed skill fit?** That is the stated condition for `more-gohighlevel-tools`. It reads or changes parts of GoHighLevel other than lead follow-up, and it shows everything MakeBox can do there.